**Checking that Linear is reachable without filing a junk ticket**

Fatima has just finished hooking Claude up to Linear for her marketing team. To see whether it worked, she considers asking for a ticket titled "test, please ignore" and deleting it afterwards.

Claude Tag offers a cleaner check for its Linear connector. Fatima goes to a channel where the connector is on, starts a new thread, and asks:

```text
@Claude what can you access from this channel?
```

Linear appears in the list once the connector is live. Two conditions matter for the check. The channel must be one where the Linear connector is on, and the thread should be new, because new threads pick up the connector on their own. In an existing thread, Claude has to be asked to use the service by name.